**Q: A teammate says enabling web search wipes the whole prompt cache on the Claude API, tool definitions included. True?**

Not quite. Prompt caching stores a request's prefix in three levels, ordered `tools` → `system` → `messages`. Enabling or disabling the web search tool invalidates two of them: the system cache and the messages cache. The change that invalidates all three levels is modifying tool definitions, which may be what your teammate has in mind.

Toggling web search still costs you the cached system prompt and conversation history. There is a separate risk on models with preserved thinking: adding the web search tool invalidates the thinking blocks after that edit, and a request that sends them back can get a 400 error. Changing tools by appending a message avoids that error.